**Reuse as a design principle at MVB Bank**

MVB Bank's approach to automation with Claude, described in an Anthropic case study, rests on building a component once and applying it across many processes. The bank calls these components digital workers.

The approach grew out of an observation. MVB's first digital worker was a standalone tool built for one loan operations process, and the team then found that roughly 80% of the technical work does not change between processes. It rebuilt the document-reading worker on Claude so that it could be reused and governed the same way in every place it runs. Reading the document is the hardest step, so each new process begins from a worker the bank already trusts.

Reuse depends on knowing where an existing worker fits, and MVB built a second digital worker for that purpose. It leads a team through mapping its process, points out where the process can improve, and recommends solutions drawn from technology and digital workers already in place at the bank. The case study also reports that process improvement reviews fell from 40 hours to 2, which lets new automations start sooner on assets the bank already governs.

The design limits where AI appears. Claude takes only steps requiring judgment, such as working out a document's meaning, while robotic process automation (RPA) and other established tools perform routine steps.

More than 130 use cases have been identified by MVB's teams, including an internal knowledge assistant. COO and CIO Mike Giorgio described the mindset this way: "We think like a technology company that happens to be a bank." CEO and President Larry F. Mazza said the bank sees future upside in operating leverage and cost management.